**Q: With federated auth on the Claude Platform, I take it I can trace activity back to a specific workload in the logs. Correct?**

Correct. With Workload Identity Federation (WIF) on the Claude Platform, every exchange and every request is recorded against the workload's service account in your organization's audit logs. A service account is the identity that a federation rule binds an external identity to, and Anthropic introduced service accounts so that each workload can have its own identity, roles and audit trail instead of a shared API key. The record covers both the exchange, in which the workload's signed OIDC token is traded for a short-lived access token, and the requests themselves.